MCP servers that share a namespace with a Claude Enterprise MCP tunnel Helm release are allowed by default under the chart's egress policy, but only while the server list has no entries. Adding a single entry removes that allowance, so the list has to name every routed server, in the namespace or outside it. None of this applies unless the cluster's network plugin enforces NetworkPolicy. The list is `networkPolicy.egress.mcpServers`, and the switch that turns on the limit for the tunnel pods is `networkPolicy.egress.enabled: true`.